# Questions and answers: folders, worktrees, and dev servers in Claude Desktop SSH sessions

An SSH session in Claude Desktop runs Claude Code on a remote machine. These answers pick up once **Test connection** has succeeded.

**What is left before Claude Code starts working?**
Save the connection by selecting the **Add SSH connection** button, then open your code folder in the **Select remote folder** dialog and select **Select folder**. The session starts when you type a task in the prompt box and press **Enter**.

**The folder dialog never appeared. Where is it?**
Select **Choose folder** next to the environment selector. If that opens a menu, select **Folders** when it's there, then the **Open a folder on** item for your connection.

**How should I answer `Trust this workspace?`**
Select **Trust workspace** only if you trust what the folder contains.

**Can I decide where Desktop creates worktrees, its separate working copies of the project?**
Usually. Find the connection under **SSH** or **Other machines** in the environment selector, hover over it, and click the gear icon, followed by **Edit connection…** if that appears. Enter a remote folder such as `~/worktrees` in **Worktree folder** and select **Save changes**. There are two exceptions in which Desktop keeps worktrees inside the project folder: the remote machine runs Windows, or your organization restricts which folders sessions may use.

**How do I view a dev server that runs on the remote machine?**
Forward its port to your computer, then open it in your browser.

**Our organization runs Desktop on Amazon Bedrock. Do we set it up the same way?**
No. Desktop on a third-party provider has its own third-party SSH guide for setting up SSH sessions.